The anchor activity, as defined in the math reference of Anthropic's `k12-lesson-differentiation` skill, is a standard-aligned task for early finishers and not busywork. Claude writes it in student-facing form in the field `shared.anchor_activity`, and it is printed on all three worksheets (below, at and above) as well as appearing in the teacher plan. An anchor activity that exists only as a description in the plan counts as a failure. It is one of the four elements that rule R5 requires.